**Decision guide: which Anthropic security effort matches which reader**

Anthropic has described separate security efforts for open-source projects, for enterprise customers and for critical infrastructure. This guide points each kind of reader to the one that fits.

**You maintain an open-source project and want it checked for vulnerabilities.** The relevant service is OSS Scanner, whose launch Anthropic announced in an article dated October 8, 2026. A project has to opt in. Anthropic said that projects which join will pay nothing and will receive thorough security scans on a periodic basis, carried out by its strongest models. The scanner draws on what Anthropic experienced while using Claude to find vulnerabilities during Project Glasswing.

**You are an enterprise customer asking how data retention and misuse detection fit together.** The article to read is "Developing Enterprise Frontier Safeguards with our customers", dated September 1, 2026. Enterprise Frontier Safeguards, abbreviated EFS, joins two things: the privacy of zero data retention, and safeguards for detecting misuse that Anthropic calls state-of-the-art. As the title says, Anthropic described developing EFS together with its customers.

**You defend critical infrastructure and want to know what has been tried with AI.** Anthropic's partnership with Pacific Northwest National Laboratory is the closest match. It was described on January 8, 2026 in "Experimenting with AI to Defend Critical Infrastructure". The work was exploratory: the partners looked at how AI can help defenders find vulnerabilities and fix them ahead of attackers.